**Charts started showing up in Claude Code under results from my MCP metrics tools. I never installed a charting plugin. What is this, and can I stop it?**

That is easel, a built-in mod that Claude Code 2.1.330 added on November 20, 2026, so there was nothing for you to install. It draws charts in two situations: when you ask for one, and under metrics results that come back from MCP (Model Context Protocol) servers.

To stop the charts you didn't request, open `/config` and turn automatic charts off.

Availability has limits. The release brought easel to Pro and Max plans and, where available, to Team and Enterprise plans, on macOS and Linux.